**curl for sending a custom tool's result to a Managed Agents session, headers included, please. And when do I send it?**

Send it once the agent's call is allowed and your client has run the tool, since custom tools in Claude Managed Agents are executed by you. If the call was paused with `"evaluated_permission": "ask"`, it needs your `allow` confirmation first. The output travels as a `user.custom_tool_result` event, with `custom_tool_use_id` identifying the call and `content` holding text blocks. Replace `sevt_abc123` with the real ID.

```bash
HEADERS=(
  -H "Content-Type: application/json"
  -H "x-api-key: $ANTHROPIC_API_KEY"
  -H "anthropic-version: 2026-10-21"
  -H "anthropic-beta: managed-agents-2026-04-01"
)

curl -X POST https://api.anthropic.com/v1/sessions/$SESSION_ID/events \
  "${HEADERS[@]}" \
  -d '{
    "events": [
      {
        "type": "user.custom_tool_result",
        "custom_tool_use_id": "sevt_abc123",
        "content": [{ "type": "text", "text": "No linting errors found." }]
      }
    ]
  }'
```